**Q: Pausing a deployment isn't editing it, so why did `ant apply` reject ours after we paused it over the holidays and switched it back on?**

From version 2.18.0 of the Anthropic CLI, `ant apply` refuses a Claude Managed Agents deployment that was paused or unpaused since its last apply. Who did it makes no difference, and the refusal happens even when the server paused the deployment after a failed run.

That apply needs `--force`:

```sh
ant apply --force deployments/nightly.md
```

Before adding the flag, check that nobody made other changes to your resources, and repeat that check every time rather than making `--force` a habit. A coding agent should have the user do the check and add the flag only once the user says to go ahead.